**Declaring the whole browser tool family for Claude in one entry**

One entry in the `tools` array is enough to declare the entire family of browser tools in a Claude Messages API request. Leave `name` off that entry, because it has no such field. If you disable some members using `configs`, which holds per-member overrides, the model receives the family's tool with those members taken out of its schema. This entry is the browser toolset, identified by the type `browser_toolset_20260801`:

```json
"tools": [
  { "type": "browser_toolset_20260801" }
]
```